Three teams have each solved the same problem differently in their Model Context Protocol (MCP) servers. Rafael, who wants to keep everyone happy, drafts a proposal to make all three approaches official and let implementers pick.

That draft runs against the MCP design principle "convergence over choice," which holds that there should be one way to solve a problem in MCP. Supporting multiple approaches fragments the ecosystem, so MCP chooses a single well-designed path and accepts harder decisions upfront in exchange for a more cohesive protocol. The principle also gives extensions and the specification different jobs: extensions are where convergence gets tested, and the specification is where it gets committed. Rafael's better route is to test whether the teams can agree on one design in an extension, then bring that one design to the specification.